A pK–12 educator who plans to train colleagues in AI fluency can get a ready-to-run workshop kit from a 45-minute, 4-lesson Claude Academy course named "AI Fluency for pK-12 Train the Trainer". When the goal is the educator's own practical skill, in support of student learning, the better fit is the 3-hour course made with Teach For America, which has 10 lessons and 1 quiz and is titled "AI Fluency for pK–12 educators".